`/create-docker-mcp-tunnel`, the quickstart command in Anthropic's mcp-tunnels plugin, keeps its Docker Compose setup minimal because its goal is fast local testing of an MCP tunnel. For a hardened single-host deployment it points the user to the "Deploy with Docker Compose" documentation instead. The hardening measures it names for that deployment are a non-root user, a read-only root filesystem (rootfs), `cap_drop: ALL` and `no-new-privileges`.